**Four things you can tune when polling for work**

Four behaviors are adjustable when your code polls a self-hosted Claude Managed Agents (beta) queue:

- Stopping on an empty queue: `drain` (Go: `Drain`).
- The wait per poll: `block_ms` (TypeScript: `blockMs`; Go: `BlockMs`).
- Reclaiming items that were claimed but never acknowledged: `reclaim_older_than_ms` (TypeScript: `reclaimOlderThanMs`; Go: `ReclaimOlderThanMs`).
- Posting a stop signal for each item after the loop body: `auto_stop` (TypeScript: `autoStop`; Go: `AutoStop`).

All four are options of the SDK work poller, created with `work.poller()` in Python, `new WorkPoller()` in TypeScript and `environments.NewWorkPoller()` in Go.